During a concert on-sale, a ticketing assistant can't afford to show fans an error because stale reasoning was resent. It runs on Claude Opus 5.5 with compaction (beta) and keeps recent turns after the summary block.

For production, set `prefix_mismatch_behavior` to `"drop_block"`:

```python
thinking={"type": "adaptive",
          "block_binding": {"prefix_mismatch_behavior": "drop_block"}}
```

Send the `thinking-binding-controls-2026-08-01` beta header along with `compact-2026-09-04`. Requests then succeed even when a condition for kept thinking doesn't hold, for example after `system` or `tools` changed or a kept message was edited.

The loss is visible in the response. Each dropped block appears in `input_transformations` with `reason: "prefix_binding_mismatch"`. Compare an entry's `path` with your message list: when it falls in a kept turn, a condition didn't hold for that turn's thinking. Those entries are what to alert on, since the request itself returns no error.